A translator on Claude Free is deciding whether to finish a research interview she has started. Her main question is whether anyone outside Anthropic, such as an outside researcher or a reporter, might receive what she contributes.

The interview runs on Anthropic Interviewer, a research survey tool on Claude Free, Pro and Max. For sessions completed on or after March 23, 2026, Anthropic may share Study Participation Data with select third parties such as external researchers or journalists. Study Participation Data means her responses, any associated survey or study metadata, associated account data, and participation metadata such as timestamps and session identifiers. The purpose of such sharing is to support open research and inform public understanding. It happens consistent with the choices she makes during a session, where applicable, so she should weigh any such choices with outside sharing in mind.